Does every customer need to qualify before you give them Enterprise Frontier Safeguards (EFS)? In one kind of offering built on Claude, yes, and they must qualify at the point you first serve them. In the other kind, when it runs on Claude Platform, the whole customer base can be served, with qualification demanded only of customers who store their own safety data and review their own Safety Cases. The strict case is the promptable offering, and the broad case is the non-promptable offering.